**Stream events or final message: two ways to read a resumable response**

Resumable Messages requests on the Claude API (beta) should be streamed, as other long requests are. One way to get the response is to assemble it from stream events, dropping from `content` any block that closes with `incomplete: true`. The other is the SDK's final message, whose fields match a non-streaming response. In Python:

```python
import anthropic

client = anthropic.Anthropic()

with client.beta.messages.stream(
    model="claude-opus-5-6",
    max_tokens=32768,
    messages=[{"role": "user", "content": "Write a 20,000-word guide to SQL indexes."}],
    resumption={"type": "enabled"},
    betas=["resumption-2026-10-08"],
) as stream:
    response = stream.get_final_message()

print(response.stop_details)
```